The engineer behind a library catalog search tool submitted his Claude connector for review and watched its status read **In review**. Today the Claude Console shows **Test link only**, and he suspects the request was lost and considers sending it again.

Resubmitting is the wrong move if the connector was approved. In sign-up from your connector, the beta feature that offers **Continue with Claude** to people adding a connector, approval and activation are separate moments. An approved connector reads **Test link only** in the **Sign-up with Claude** column until Anthropic turns on the dialog box, and it shouldn't be submitted again.

Since the column alone doesn't reveal an approval at this stage, and Anthropic doesn't email review results, he contacts Anthropic support to learn whether his connector was approved. Until the dialog box is turned on, it appears only on the connector's test page.